Fatima leads a three-person platform team that has just finished the Claude Agent SDK workshop. Her draft plan for next sprint has a single large ticket: replace all of the practice data with live company systems in one go.

The workshop recommends starting narrow. Its Python project has 19 tools, all of them mocks that read static JSON, and the advice is not to rewrite all 19 at once. The team should swap one tool to its real API, verify that it works, and then expand.

This order is possible because each `@tool` function has a fixed contract of name, description and input schema, so one function body can change while the agent's behavior stays the same. Fatima splits her ticket accordingly. The first task moves `search_knowledge_base` to the team's internal wiki search and confirms the results, and later tasks take on further tools such as `get_ticket`.